# Proposal review: adding refresh tokens to a live Linked billing product

**Background.** The product uses Linked billing, a beta Claude API feature through which customers pay for Claude usage from their own Claude organization. It now needs refresh tokens, which obtain new customer access tokens without asking the customer again.

**Proposal as submitted.** Register a new OAuth app with **Offline access** enabled, test it, make it the production app, and keep the stored connection IDs.

**Finding 1: the new app can't use existing connections.** A customer's connection works only with the app that they linked. Linked billing belongs on one production app for the whole time the product offers it, so the change should be made on the current app.

**Finding 2: a second app is suitable for testing only, and is optional.** It would have its own connections, test users, status, and operator service account (the account that bills customers), none shared with production. Any new app starts in testing, which is also why a team setting up for the first time can try linking on its production app with test users.

**Finding 3: connection IDs change.** The revised steps for each linked customer are:

1. Turn on **Offline access** on the production app's **Permissions** tab.
2. Send the customer through the same approval as the first time, with their existing user profile and no unlinking, asking for these scopes:

```
billing:attribution offline_access
```

3. Replace the stored connection ID with the new one from the code exchange.

**Finding 4: allow for a delay.** A pushed authorization request for a scope that the app doesn't have gets `invalid_scope` from `auth.claude.com`. So does one sent in the few minutes after the scopes change. In that second case, wait and resend it.